**Repeated prompts for Microsoft 365 write tools: two causes**

When Claude asks before each call to a local Microsoft 365 connector write tool in a Code session, although Claude Desktop 20.12914.0 or later supports approvals for several calls, two conditions are worth checking. The connector entry's `toolPolicy` may allow the tool solely through a wildcard pattern like `outlook_*`, which also means tasks offer nothing longer than **Allow for this task**. Alternatively, the session may be running on an SSH host whose Claude Code version is older than 2.1.301.